**Knowing when the agent has finished**

Marco's script sends a question to his agent, sleeps for ten seconds and then reads the answer. Sometimes the answer isn't there yet, and sometimes the script waits longer than it had to.

One way to wait on a Claude Managed Agents session is to poll its event list until the last event's `type` is `session.status_idle`, with a deadline so that the loop can time out. The Claude Cookbook tutorial on prompt versioning and rollback, published April 7, 2026, polls every second for up to 60 seconds with the Python SDK:

```python
import time

deadline = time.time() + 60
while time.time() < deadline:
    events = client.beta.sessions.events.list(session.id).data
    if events and events[-1].type == "session.status_idle":
        break
    time.sleep(1)
else:
    raise TimeoutError(f"session {session.id} did not idle within 60s")
```

The `else` branch runs only when the deadline passes without a `break`. After a successful exit, `events` holds the list from which Marco reads the reply.